**Cases where a Claude Code plugin marketplace is unnecessary**

A plugin marketplace, the catalog defined by `.claude-plugin/marketplace.json`, distributes Claude Code plugins and updates to a group you choose. Three situations have a different route:

- One plugin going to a few people: send them the plugin's directory or a `.zip` of it.
- A plugin offered to everyone: submit it to Anthropic's directory.
- A plugin that only you use: load it with `--plugin-dir`, or save it in your skills directory.

None of these requires creating a marketplace of your own.